`proposal-builder` is one of the skills in Anthropic's Small Business plugin governed by the owner's document format preference, which applies at Step 5. At that step, DOCX and PDF versions of the proposal are produced only when the stored preference calls for them. The HTML artifact, a styled page shown in the conversation, is the default and is always offered regardless of which format the owner chose.